**Q: I write a lot of content for sites and I basically live in Claude all day. A colleague told me the Lindo AI plugin can build whole websites from inside Claude, and not only blog posts. Did she get that right?**

She did. The Lindo AI extension, listed as a plugin in the Claude marketplace, lets you create three kinds of content using AI directly from Claude: websites, pages and blog posts. That description comes from Lindo AI's marketplace listing, which presents Lindo AI as a website builder platform for agencies. Each kind of content has a matching tool in the extension: `create_website` for a website, `create_page` for a page and `create_blog` for a blog post.